**`gen_ai.conversation.id` in Managed Agents spans**

`gen_ai.conversation.id` holds the session thread ID on the OpenTelemetry spans of a Claude Managed Agents session. Grouping spans by this attribute isolates one thread, which matters when multiagent orchestration is on and a session can have several threads. Sort the grouped spans by start time to read that thread as a transcript. For the whole session with all its threads, group by `anthropic.session.id` instead.